Farmers text questions to an SMS advice line and expect one reply. The Python backend collects every message Claude produces into a list and discards all but the last, which is more plumbing than the job needs.

The Python SDK's beta tool runner, which executes tools and handles the request/response cycle, has a direct route. When intermediate messages don't matter, `runner.until_done()` returns the final message. In this example, `get_weather` and `calculate_sum` are functions defined with the `@beta_tool` decorator, and only text blocks are printed:

```python
client = anthropic.Anthropic()
runner = client.beta.messages.tool_runner(
    model="claude-opus-5-6",
    max_tokens=1024,
    tools=[get_weather, calculate_sum],
    messages=[
        {"role": "user", "content": "Weather in Fresno, CA? And 120 + 85 acres?"}
    ],
)
final_message = runner.until_done()
for block in final_message.content:
    if block.type == "text":
        print(block.text)
```

The run finishes when Claude replies without a tool use, or at `max_iterations` if that is set.